A systems administrator at a publishing house, Marguerite, has the address for changing someone's role in a workspace worked out. She now wonders how much she must put into the request itself, and has drafted a large JSON object with the person's ID, the workspace's ID and the role.

Most of that is unnecessary for the Claude API's Update Workspace Member endpoint. Its request body has a single parameter, `workspace_role`, of type `WorkspaceRole`, which gives the new workspace role for the user. The two IDs go in the path, `POST /v1/organizations/workspaces/{workspace_id}/members/{user_id}`. Her body shrinks to this:

```json
{
  "workspace_role": "workspace_admin"
}
```

Marguerite sends it with the header `Content-Type: application/json`. To assign a different role, she swaps the value for `"workspace_billing"`, `"workspace_developer"`, `"workspace_restricted_developer"` or `"workspace_user"`.